**Q: Eval cases, transcripts, round folders: after `/claude-api hillclimb` it's all sitting untracked in my repo. Delete or keep?**

You have three options for an uncommitted eval and flow directory:

1. Commit the eval.
2. Commit the eval plus the transcripts.
3. Don't commit.

Committing the eval is the recommended choice. The change to your Claude app that goes into the PR is only half the value of the work. The other half is being able to re-baseline on the next model, meaning measure a fresh starting score, without rebuilding the eval. Get fresh file and size counts before you decide, because the directory now holds multiple rounds.